**Decision guide: which `product` value holds the usage you want?**

With `group_by[]=product`, each row of the legacy Claude Enterprise report `GET /v1/organizations/analytics/usage_report` names the product surface that produced its usage. The endpoint needs an API key with the `read:analytics` scope, and new integrations should use `GET /v1/organizations/analytics/usage`. Values include `chat`, `claude_code`, `cowork`, `office_agent`, `claude_in_chrome`, `claude_design`, `claude-tag`, `chat_cowork_unified`, `claude_meetings`, `science` and `cc_security_autopatch`.

**If you want Claude in Slack,** read `claude-tag`, the value for Claude Tag. It is spelled with a hyphen.

**If you want chat or Cowork usage,** read `chat_cowork_unified` alongside `chat` and `cowork`. Chat and Cowork unified puts Cowork's features inside claude.ai chat, and once a member has it turned on, their chat and Cowork usage is reported under `chat_cowork_unified` in place of the other two values. The value works as a filter only where Chat and Cowork unified is available.

**If you want Claude Meetings,** start with `claude_meetings`, which is work that Claude Meetings runs for the organization and not for a user account. Expect part of that work under `claude_code`, including work from before your organization's reports began to show `claude_meetings`. Other meeting usage, for example Claude using a member's connectors during a meeting, is reported as the member's own usage.

**If you want Claude Science,** read `science`, but remember that use of the Claude Science plugin in chat and Cowork can be reported under `chat`, `cowork` or `chat_cowork_unified`.

**If you want Claude Security,** read `cc_security_autopatch`, the work that Claude Security runs for the organization.

**If usage seems to belong nowhere,** check two places. `product` can be null when usage can't be attributed to a known surface, and some unattributed usage is reported as "other".